Ines finished a Python helper that returns the current time, tested it in her terminal, and saw correct output. Then she opened the chat window of her veterinary clinic's assistant, built on the Claude API, asked for the time, and found that her helper was never used.

Her helper is a tool function, a plain Python function meant to be executed when Claude decides it needs extra information. Creating that function is only the first step. Two more follow. Ines needs to write a JSON schema that describes the function to Claude, and then she needs to integrate the tool into her chat system. The order is function, then schema, then integration, and so far she has completed only the first.